A cybersecurity training company has a small tool that uploads its team's replies to safety reviews into an S3 bucket. The tool was copied from another project and encrypts every upload with that project's KMS key. The developer wonders which permissions it needs and whether the key matters.

It does. The bucket is customer-owned storage for Enterprise Frontier Safeguards (EFS, in beta), and your team's responses to Safety Cases go under `review-responses/`. Anthropic is unable to read a response encrypted under a different KMS key, so the tool must drop its custom key and rely on the bucket's default encryption.

On top of read access to Transcripts and Safety Cases, the users who write responses need two more permissions in their own IAM policies:

* `s3:PutObject` on `review-responses/*`
* `kms:GenerateDataKey` on the bucket's key

Nothing created by the Claude Console's setup file has to be modified for this.